**Streaming is just a delivery mechanism, right? Surely I can turn it on for our Claude API app and skip the quality check, since it costs nothing extra.**

Run the check anyway. "Adds no cost" describes dollars only and says nothing about answers. In Claude API latency work, no change counts as free, safe or unable to alter answers until your project's eval shows that quality held on your workload. That rule covers streaming, caching and limits alike, because every workload differs.

Calling the change a win takes one more piece of evidence: a measurement showing that the wait actually fell. If you have no eval yet, treat streaming as a proposal and label any timings you collect "quality not checked".